**Bringing an existing Managed Agents agent into Terraform**

An agent that already exists in Claude Managed Agents can be brought under Terraform by importing it. The identifier needed for the import is the agent ID. With the Anthropic Terraform provider, which is public beta software installed from the source address `anthropics/anthropic`, the agent is imported as an `anthropic_beta_agent` resource. For a resource labeled `example_beta_agent`, the `terraform import` command reads as follows, with the real ID in place of `<agent_id>`.

```shell
terraform import anthropic_beta_agent.example_beta_agent '<agent_id>'
```